**Zoom Meeting SDK for Web: limitations shared by all browsers**

The Zoom Meeting SDK for Web has two limitations that apply whichever browser is used, according to the browser-support reference in the Zoom plugin for Claude (`partner-built/zoom-plugin` in the `anthropics/knowledge-work-plugins` repository). End-to-end encryption (E2EE) is not supported on any web browser. A web participant also cannot be remote-controlled, because browsers don't support this. Both gaps hold across Chrome, Firefox, Safari, Edge, iOS/iPadOS and Android, so moving a user to a different browser removes neither.